A legal team asks Omar, their Claude for Government administrator, to "switch on the big memory" for the model they use in Claude Desktop, so that long case reviews get summarized later. He searches the admin portal for a toggle and finds none.

What they want is the 1M context window, which lets Claude keep about one million tokens (short pieces of text) of a conversation in view. Omar cannot enable it from the portal, because Anthropic decides for each model whether it offers that window.

His lever is model access. The models a member sees come from the **Allowed models** of their seat tier, so he can allow a model that offers 1M. New conversations and tasks on it use the larger window; before Claude Desktop 2.31226.0, members should select the entry marked **1M context window**, or **1M** in Code.